**We haven't created our AKS cluster yet. Does the network policy engine we choose limit self-hosted Claude Managed Agents later?**

It decides which egress modes the sandboxes can use. With `calico` or `azure`, you keep `egress.mode: publicInternet`. The `closed` and `gateway` modes need `cilium`, so choose that engine if you want either one.

Cilium is one of three requirements for those modes. You also need the extra setup described in the release archive's documentation, and LocalDNS must be off in every pool that can run sandboxes or the egress gateway. LocalDNS is a DNS proxy on each node, and AKS might turn it on automatically. In `closed` and `gateway` modes, a sandbox that can reach it doesn't start.